A freelance developer shows a client a draft for a wine shop's site, and the client says it looks like a template: a default font, a purple fade behind the headline, and the same boxes seen everywhere. The developer wants the next draft from Claude to steer clear of those habits.

Frontend Design, a plugin in the Claude marketplace, is built with that aim. Its listing says it intentionally avoids common patterns, and it names three: generic system fonts, predictable purple gradients, and cookie-cutter components. These match the client's three complaints. The avoidance serves the plugin's stated goal, which is interfaces that stand out from generic AI-generated designs. In place of those patterns, the listing describes distinctive typography and color palettes and bold aesthetic choices. With the plugin installed, the developer asks Claude to build the shop's interface, and the skill activates automatically.